`<repo-root>/CLAUDE.md`, the markdown file at the top of a repository, is the main `CLAUDE.md` in Claude Code. Its scope is that project, and it holds the project's architecture, conventions and commands. Although Claude Code also reads a machine-wide file and subdirectory files, most teams need only this one. Commit it to git so that everyone on the team benefits from the same instructions.